**Q: Quick check before I bump versions: does `mcp-client-2026-09-15` lose anything from the 2025 MCP beta, and where can I use it?**

It includes `mcp-client-2025-11-20`, so you send the newer header in place of the older one rather than listing the two together. The `mcp-client-2026-09-15` beta for the MCP connector is offered on the Claude API and on Claude Models on Google Cloud (Anthropic managed). Before switching, look at your response handling. Under the newer beta, a response for which the API fetched a server's tool list starts with `mcp_tool_listing` blocks, one per server fetched, and code that reads `content[0]` has to skip them.